**Q: I've got a quarter's worth of customer call recordings transcribed and no time to read them all. Is there a ready-made way to have Claude pull out what people keep bringing up?**

Yes. Claude Academy has a sales use case for Claude Cowork called the transcript theme extractor, estimated at 10 minutes. You give Cowork a folder of call transcripts, and it reads them and clusters what customers say into themes. Each theme gets a count and a quote, so you can see how often a topic came up and how a customer phrased it. Cowork then writes a one-page themes brief aimed at product and marketing and saves it in the same folder.